**Why a Monitor command is reviewed despite an allow rule**

A Claude Code user may have a rule allowing Monitor commands and still see them go through the same review that Bash commands receive. That outcome is expected when auto mode is active. On August 19, 2026, Claude Code 2.1.236 changed auto mode to set `Monitor` allow rules aside while it is on, which put the two kinds of command under the same review.